Selecting a participant by clicking their video cannot be implemented in the parent window's WndProc when using Custom UI mode of the Zoom Meeting SDK for Windows. Mouse and keyboard events over the video area go to the SDK's child window, whose own window procedure intercepts them, and the parent never sees them. The SDK forwards them back to the app, and the place to handle such clicks is `onWindowMsgNotification`.